A regional sales director has two jobs this week. She must map out a new territory for an incoming rep, and she must decide which existing customers look ready to expand. She wants to know which kind of record suits each job.

The Prospector usage guide in the Common Room plugin, a partner-built plugin in anthropics/knowledge-work-plugins, assigns uses to its two object types. It recommends `ProspectorCompany`, the net-new companies from Common Room's external data graph, for territory planning and top-of-funnel list building. It recommends `Organization`, the accounts already in the Common Room workspace with their signal history, for prioritizing warm accounts, expansion candidates and intent signals. Her territory map is a `ProspectorCompany` task. Her search for customers ready to grow is an `Organization` task, since those records hold the signals, scores and CRM data.